A quality analyst at a travel agency has been asked two things by colleagues. One developer wants a test handed over in Playwright form, and a team lead who works with Xray wants it tied to the team's mabl tests and plans. The analyst checks whether the mabl plugin in the Claude marketplace lists anything for either request.

It does. The plugin is the MCP server for mabl, a test automation harness, and alongside its analysis, creation, and editing tools it lists these four:

```
assign_xray_to_mabl_plan
assign_xray_to_mabl_test
export_mabl_test_playwright
get_current_user
```

By name, `export_mabl_test_playwright` matches the developer's request. The two `assign_xray` tools match the team lead's, with one for a mabl plan and one for a mabl test. The fourth, `get_current_user`, is named for retrieving the current user.